**Creating, finding and removing organization webhook endpoints**

Four basic tasks on an organization's webhook endpoints map to two paths in the Claude API's beta Organization endpoints. Making a new one and seeing all existing ones both go through the path without an ID:

```
POST /v1/organizations/webhooks
GET  /v1/organizations/webhooks
```

Looking up or deleting one particular webhook endpoint requires its ID in the URL. For that the caller uses `GET` or `DELETE`, respectively, on `/v1/organizations/webhooks/{webhook_endpoint_id}`.